**Q: Reviewing a teammate's pull request, and it adds something they call a "beta header". What's the purpose of that?**

On Claude Platform, beta headers give you access to experimental features and new model capabilities before those become part of the standard API. Your teammate's change is there to reach something that hasn't joined the standard API yet. An example is `managed-agents-2026-04-01`, the header for Claude Managed Agents. Dynamic workflows require it; that's the feature where an agent writes a program to run many agents and starts runs of it. Dynamic workflows are in beta on every model, across the Claude API, Claude Platform on AWS, and Claude Models on Google Cloud (Anthropic managed).